**Where to look when building on the Zoom Chatbot API: a decision guide**

The Zoom plugin is a partner-built Claude plugin, kept in Anthropic's knowledge-work-plugins GitHub repository, that helps plan, build and debug Zoom integrations. For chatbot work, its rest-api skill sends different questions to different places. Link unfurls serve as the running example here.

**Which endpoint exists, and what is its exact path?** Use `references/chatbot.md` in the rest-api skill. This file is the plugin's authoritative endpoint inventory for the Chatbot API, mirroring Zoom's official API Hub OpenAPI document, and it states that its methods and paths are generated from the API Hub `paths` object. For link unfurls it lists the operation ID `unfurlingLink` with this method and path:

```
POST /im/chat/users/{userId}/unfurls/{triggerId}
```

**Which scopes does the operation need?** Go to the Zoom API Hub page for that operation. Scopes are the named permissions for calling the API. The inventory's endpoint table has no scope column, and its notes explain that scope names are defined per operation and frequently use granular names. The exact scopes for `unfurlingLink` should be checked there before implementation.

**How are calls orchestrated?** Read the rest-api skill's `examples/` folder, which chatbot.md designates for orchestration patterns.

**Can a path name be taken from an example?** The note in chatbot.md says the examples are not canonical for path names. Endpoint discovery is the job of the inventory, so the unfurl path should come from chatbot.md.